A support engineer for a project-management agent wants more than pass or fail on a customer's broken connection. He needs to see which step failed and whether a renewal was possible.

Claude Managed Agents (beta) returns that detail from `mcp_oauth_validate`, the call that checks an `mcp_oauth` credential (an OAuth login for an MCP server) stored in a vault. The response is a `vault_credential_validation` object:

```json
{
  "type": "vault_credential_validation",
  "credential_id": "vcrd_01ABC...",
  "vault_id": "vlt_01XYZ...",
  "validated_at": "2026-04-29T17:12:00Z",
  "has_refresh_token": false,
  "status": "invalid",
  "mcp_probe": {
    "method": "initialize",
    "http_response": {
      "status_code": 401,
      "content_type": "application/json",
      "body": "{\"error\":\"invalid_token\"}",
      "body_truncated": false
    }
  },
  "refresh": {
    "status": "no_refresh_token",
    "http_response": null
  }
}
```

`mcp_probe` includes the failed MCP handshake step, here `initialize` answered with a 401. `refresh` includes the outcome of the attempted refresh, here `no_refresh_token`, which agrees with `has_refresh_token` being false. Because the top-level `status` is `invalid`, the customer should be prompted to re-authorize.